**Choosing limits before you pre-resize for Claude**

Claude models fall into two resolution tiers with different image limits. The standard tier allows 1,568 px per edge and 1,568 visual tokens, while the high-resolution tier allows 2,576 px and 4,784 tokens. The right target size depends on the tier, so look it up first. In Python, those numbers go into the `max_edge` and `max_tokens` parameters of Anthropic's reference helper, whose signature is `resized_size(width, height, max_edge=1568, max_tokens=1568)`. Omitting them gives standard-tier results, and `max_edge=2576, max_tokens=4784` gives high-resolution-tier results.